The survey build prompt, `05-survey-build.md`, in Anthropic's Claude Code Migration Kit has four placeholders to fill in: `[build command]`, `[module]`, `[fixer model]` and `[reviewer model]`. `[build command]` is the command that gets run over everything to produce diagnostics. `[module]` is the migration target's module granularity. The two model placeholders are taken from the Model plan that was signed off at the feasibility gate.